**Rehearsing events and checking the guidance**

Lena tests software for a wholesale coffee importer. The company's Airwallex integration is nearly done, and she has two jobs left: to rehearse a transfer's outcome and a deposit, and to check the team's work against Airwallex's written guidance.

Airwallex Developer, a Model Context Protocol (MCP) server listed in the Claude marketplace, has a pair of tools for each job. Its two simulation tools are `simulate_transfer_result` and `simulate_create_deposit`. Its two documentation tools are `search_public_docs` and `read_integration_best_practices`.

These four are part of a set of 12 tools, and they correspond to the server's description, which names knowledge search and simulations among the stages of the developer lifecycle that it supports. Lena adds the server with the listing's "Add to Claude" link and uses Airwallex sandbox credentials to begin.